`axt.anthropic.com/<organization UUID>` is the origin, the fixed string that identifies one organization's Access Transparency transparency log (beta). A verifier assembles it locally instead of copying it from an API response. The UUID comes from the Organization page of the Claude Console, `platform.claude.com/settings/organization`. The Compliance API's Activity Feed serves that same UUID as `organization_uuid`, but do not take it from there. The UUID is what makes a checkpoint (the log's signed commitment to its entries) yours, so it cannot be supplied by the API under verification.